Whether an organization uses customer-managed encryption keys decides what happens to JSON output settings when Claude Opus 4.5 or earlier code is ported to Claude Fable 5.2. With such keys, the old `output_format` parameter is removed, no replacement is sent, and the application validates the JSON itself. Without them, the parameter is renamed. A Go or C# developer writes `OutputConfig.Format`, a Java or PHP developer writes `outputConfig.format`, and a Ruby developer writes `output_config.format_`. All of these correspond to the Messages API's `output_config.format`.